An error handler that checks for a single code does not cover every failed request for a spend limit report. The Claude API has general HTTP errors that any method may return, in addition to whatever codes a method defines for itself. For the beta endpoint that lists members' effective limits and period-to-date spend in Claude Enterprise organizations, the method's own code is `organization_type_not_supported` (status 400), and the general errors apply too. That endpoint is List Effective Spend Limits, at `GET /v1/organizations/spend_limits/effective`.